Seedance R2V (reference-to-video) is the video step in the QuickDesign skill's UGC (user-generated content) workflow. The image edited with `nano-banana-2` is passed to it as `@Image1` for Segment 1, and Seedance derives the first frame of the video from that image. The skill says that an edit which looks "AI-rendered polished" instead of like a "real creator selfie" passes that polished feel to the entire 12-second video, so the UGC authenticity is lost.